# Tabletop exercise: a user profile gets restricted

This exercise is for a team that offers Enterprise Frontier Safeguards (EFS) to its own customers, called end customers, on Claude Platform. Its product contains one non-promptable offering and one promptable offering. Read each prompt aloud and answer before looking at the notes.

**Prompt 1: The shared user profile for the non-promptable offering is restricted. It covers 300 end customers. How many are affected?**

All 300. A restriction or ban on a shared user profile reaches every end customer that the profile covers.

**Prompt 2: Is any traffic from the promptable offering running under that profile?**

There should be none. A promptable offering's requests must stay off a shared user profile, and the fact that both offerings ship inside one product creates no exception. If the logs show promptable requests carrying the shared profile's ID, the routing is wrong and needs fixing regardless of the restriction.

**Prompt 3: Which profiles should the promptable traffic be using?**

One per end customer. Every end customer of a promptable offering has a single user profile of its own, and the count rises to two when that end customer serves Claude to its own customers.

**Prompt 4: During cleanup, an engineer wants to reassign an end customer to a new user profile. That customer was already moved 12 days ago. Can it go ahead?**

Not yet. An end customer's user profile is supposed to stay fixed. Where a change is unavoidable, EFS allows no more than one in any 30-day period, and a second move after 12 days would exceed that.